**About five seconds or about 30 seconds: how long a first message waits for an MCP server**

How long the opening message of a new SSH remote session holds for a slow MCP server depends on the Claude Desktop version and on tool search. The wait lasts up to about 30 seconds in earlier versions and wherever tool search is off. Otherwise, the message can leave without a server that needs more than about five seconds to start, and Claude picks up its tools in a later message after it connects. That shorter behavior belongs to Claude Desktop 20.10192.0 or later.